Error handling written for one platform that offers Claude may not catch the same mistakes on another. Code that counts on a bad end-customer identifier being flagged has a basis only where the platform checks the identifier on every request, and just some platforms do. With Claude Models on Google Cloud (Google managed) or Amazon Bedrock, a call can come back successful while the match to your profiles remains unconfirmed. The value checked so unevenly is the user profile ID, so on those two platforms send only IDs of profiles you created.